A consultant is scoping a project for a chain of climbing gyms: automate how Claude is given logins to the booking and waiver systems. Before quoting, she needs to know what the client must have in place.

The tool is the Claude Tag API, whose credential endpoints manage the credentials in a Claude Tag Bundle. Her checklist has three items. First, the client must be a Claude Enterprise organization, because the API is available to no one else. Second, requests are sent with an Enterprise Admin API key. Third, they carry the Claude Tag API headers; the API is in beta, and its beta header value is `experimental-claude-tag-2026-10-21`.

With those in hand, calls go to URLs that start with `https://api.anthropic.com/v1/organizations/claude_tag/bundles/{bundle_id}`. Her quote should state both the beta status and the Enterprise requirement.